To set off a slide title without making the deck look machine-made, use whitespace or background color, and leave out any line drawn underneath it. The reasoning is that underlined-title decoration marks a slide as AI-generated. This prohibition, written with a capitalized NEVER, appears in the list of common mistakes in the `pptx` skill, the instructions Anthropic provides in its anthropics/skills GitHub repository for Claude's handling of .pptx and .potx files.